Beta on every model: that is the release status to record when planning around stored definitions of how Claude should behave in a session. Suppose a developer updates such a definition to move from `claude-opus-4-8` to `claude-opus-5-6`. The update generates a new version, but the feature is in beta both before and after the change. These reusable, versioned definitions of persona and capabilities are the agent configurations of Claude Managed Agents.